Deciding impartially whether a Claude-based router should replace an existing one takes evidence that holds up at scale. One way to frame it uses 100 tests: the classifier should be right 95 percent of the time, and each classification should cost, on average, 50 percent less than under the current routing method. Results compared with those figures show empirically which method serves best and what might have to change. The two figures are example thresholds for accuracy and cost per classification.